**Which key and which call for a Claude Tag channel read in Python**

An Enterprise Admin API key, placed in the `ANTHROPIC_API_KEY` environment variable, authenticates a Python read of one Slack channel's Claude Tag record. The client needs no arguments, and the only other input is the channel's `slch_` ID from a lookup. What comes back are stored values, without inherited ones. The method is `slack_channels.retrieve`, part of the beta Claude Tag API for Claude Enterprise organizations only.

```python
import anthropic

client = anthropic.Anthropic()
channel_id = "slch_011CZkZmRt4vNq8sHbYw2KdX"

channel = client.beta.organization.claude_tag.slack_channels.retrieve(channel_id)
print(channel.settings.enabled)
```